`type` and `url` are the two required fields of a `github_repository` resource, the session resource that mounts a GitHub repository in Claude Managed Agents (beta). The value of `type` must be `"github_repository"`. Three more fields are accepted and can be omitted: `authorization_token`, `mount_path` and `checkout`. A minimal resource in Python therefore has two keys:

```python
{"type": "github_repository", "url": "https://github.com/org/repo"}
```